`budget_tokens` in request code returns a 400 error on Claude Opus 5. Claude Code's `/claude-api prompt-audit` command, which reports text and settings written for a different model, caught it in a support-desk example and placed it first among 10 findings:

```text
1. budget_tokens returns a 400 on Opus 5 (support_agent.py:10). This code
   does not run against its own target model. Everything else here is
   quality; this one is an outage.
```